**Q: Claude Code is halfway through a long task and I just ran `/effort` to raise the level. Do I have to interrupt it for that to kick in?**

No. In a terminal session, after `/effort` confirms the new level, the next message you send runs at it. You have two ways to get there.

One is to wait. The turn in progress may finish at the old level, which is expected, and the message you send afterward uses the new one.

The other is to queue a message while Claude is still busy. Type something like `keep going` and press `Enter`, which doesn't interrupt the turn. Claude receives it when its current tool calls finish, or at the latest when the turn ends, and works at the new level from that point.